A developer may want to change how deeply Claude Haiku 5.5 thinks, for example while tuning the response time of a routing task. Because `claude-haiku-5-5` has adaptive thinking on by default, it chooses its own amount of thinking, guided by one setting. That setting is the `effort` parameter, which falls back to `medium` on the Claude API when a request leaves it unset.